`COMPOSE_FILE` lists the Compose files for a self-hosted Claude Managed Agents stack that uses extra ones. When you set up the terminal for an upgrade, include every file, counting `docker-compose.yml` and any `docker-compose.override.yml`. For example:

```bash
export COMPOSE_FILE=docker-compose.yml:docker-compose.egress.yml
```

A second variable, `COMPOSE_PROJECT_NAME`, is needed if the stack has a custom project name. Export that name in the same terminal.